**Why generate a CA for a proxy that speaks plain WebSocket?**

Running `openssl` during a manual MCP tunnel install can seem unnecessary once you notice that the proxy's `:8080` listener is plain WebSocket. The certificates apply one layer further in. On Claude Platform, where MCP tunnels are in research preview, a handshake is carried inside the WebSocket stream, and Anthropic checks it against the certificate authority (CA) that you registered in the Claude Console. That handshake within the stream is called inner TLS.